Client-side fallback, the beta Claude SDK middleware that retries refused Messages API requests on other models, is limited when streaming from Claude Haiku 5.5. Refusals from that model have no credit token. As a result, the TypeScript, C#, Java, and Ruby SDKs never retry them within a stream. The Python, Go, and PHP SDKs do retry, but only when the refusal arrives before any output. Check the stop reason in streaming code, because a refusal can still reach your app.